**krea-motion works for anime characters too, yes?**

It is not meant for them. The description of krea-motion, a skill in the Krea plugin in the Claude marketplace, says it is "Not for anime, character, or narrative animation" and points to the krea-generate skill for that instead. The scope of krea-motion is product, brand and marketing motion. That includes animating a product still, render, logo or mark, making reveal films, and producing web and PDP (product detail page) loops. An animated logo or a looping product render suits krea-motion, whereas an anime character scene should go to krea-generate.